`@zoom/appssdk` is what a Zoom App uses to interact with the meeting: the app works through the capabilities that `@zoom/appssdk` provides. A Zoom App is a web app built with the Zoom Apps SDK that runs inside the Zoom client, specifically in Zoom's embedded browser. This description comes from the Zoom Apps SDK skill in the partner-built Zoom plugin of Anthropic's knowledge-work-plugins GitHub repository.